**Trying or installing champion tools in Claude Code**

To test a local plugin folder without installing anything, Claude Code can be launched with the folder passed in:

```bash
claude --plugin-dir ./champion-kit
```

For a real install there are three routes: the shell command `claude plugin install champion-kit@claude-plugins-official`, the in-session command `/plugin install champion-kit@claude-plugins-official`, or browsing `/plugin > Discover`. After installing, the user opens a new session and types `/champion-kit:`. These steps set up the Champion Kit plugin, which the `claude-plugins-official` marketplace lists.